After a configuration change, testers report that a Claude API chat app now shows content almost at once. That report covers only half the picture. Something appearing earlier on screen can coincide with the actual answer landing later, because display settings, among them the `display` field in the thinking configuration, can delay the answer. The developer should compare time to first text and time to finish from before and after the change to see whether the earlier first glimpse was paid for with a slower answer.